Bookings through a climbing gym's membership assistant dipped in March, and the owner asks whether anyone altered the assistant around then. Nobody kept notes, and chat history offers only guesses.

Claude Managed Agents (beta) already holds the record. An agent is a versioned configuration, each update that changes it generates a new version, and the full version history can be listed. In Python:

```python
for version in client.beta.agents.versions.list(agent.id):
    print(f"Version {version.version}: {version.updated_at.isoformat()}")
```

`version.version` gives the version number, and `version.updated_at.isoformat()` gives its timestamp, which can be lined up against the March dip. The history is paginated, and the SDK can fetch every page, so the loop needs no paging code. Updates that changed nothing won't appear, because they create no version.